A support assistant built on Claude Managed Agents (beta) might pipe customer messages into its session as `user.message` events. If its tools use the `auto` policy, a customer's request carries the same weight as the application's own intent and may get a tool call allowed. The protection is to list the tools that the customer should not run unreviewed and give each of them the `always_ask` permission policy, as in this `configs` entry:

```json
{"name": "bash", "permission_policy": {"type": "always_ask"}}
```